`--tools` is a Claude Code option whose handling of the names Grep and Glob changed in version 2.1.162. On native builds with embedded search, explicitly listing Grep or Glob in `--tools` now provides those dedicated search tools. Before that release, the two names were silently ignored when they were listed, so naming them had no effect on such builds.